**Timeline: Selected Cases Cited in the Claim-Chart Element Templates**

The claim-chart skill in Anthropic's claude-for-legal repository ties several baseline element lists to decided cases. The jurisdiction's pattern jury instruction or statute still controls.

**1973.** *McDonnell Douglas Corp. v. Green*, 411 U.S. 792, underlies the Title VII disparate treatment template. The prima facie showing covers membership in a protected class, qualification for the position, an adverse employment action, and circumstances giving rise to an inference of discrimination. Often that means similarly situated employees outside the class were treated more favorably, or someone outside the class filled the position.

**1993.** *Harris v. Forklift Systems, Inc.*, 510 U.S. 17, is the baseline for Title VII hostile work environment. A member of a protected class shows unwelcome harassment, based on a protected characteristic, that was severe or pervasive enough to alter the conditions of employment and create an abusive working environment. Employer liability is the fifth element.

**2009.** *Gross v. FBL Fin. Servs., Inc.*, 557 U.S. 167, supports the ADEA disparate treatment template. A plaintiff aged 40 or older and qualified for the position shows an adverse employment action of which age was the but-for cause, not merely a motivating factor.

**2013.** *Vance v. Ball State University*, 570 U.S. 421, is cited for employer liability in the hostile work environment template when the harasser was a coworker. For a supervisor, the template points to *Faragher/Ellerth*.

**2019.** *Fourth Estate Public Benefit Corp. v. Wall-Street.com, LLC*, 586 U.S. 296, appears in the copyright infringement caveat: registration or preregistration must come before filing suit. That template, based on 17 U.S.C. § 501, requires ownership of a valid copyright and copying of the work's original constituent elements, and it notes that substantial similarity analysis varies by circuit.